One kind of tool addition leaves replayed thinking blocks valid on the Claude API: a new tool that is deferred and that no part of the conversation has referenced so far. The preserved-thinking prefix check, which looks for edits to what came before a thinking block, lets this change pass. Both conditions matter. The tool must still be unreferenced, and its definition must carry `defer_loading: true`.